**Showing input files and extra context in a hill-climbing report**

Someone reviewing an eval case for a Claude-powered app may need to see an image, file or URL next to the prompt. In the hill-climbing workflow (`/claude-api hillclimb`, which reruns a fixed eval after each change), the case's `results.jsonl` row can list such items, each with a `kind` of `"image"`, `"file"` or `"url"`, a `ref`, and an optional `alt`. That list is the `attachments` key. Free-form details meant for the header of the transcript go in a second optional key, a dict of any shape named `meta`.